**Q: I wrote a custom slash command and Claude Code doesn't list it. An older one does show up but mangles its arguments. Where do I start?**

The troubleshooting list in the plugin-dev command-development skill covers both problems.

When a command does not appear:

- Check that the file is in the correct directory, such as `.claude/commands/` for project commands or `~/.claude/commands/` for personal ones.
- Verify that the `.md` extension is present.
- Ensure the file is valid Markdown.
- Restart Claude Code.

When arguments don't work:

- Verify the `$1`, `$2` syntax, which captures individual positional arguments.
- Check that `argument-hint`, the frontmatter field documenting expected arguments, matches how you use the command.
- Ensure there are no extra spaces.